The Claude Security API can list and read projects and findings, resolve and reopen findings, and create and manage projects along with their repositories. To use it, create a personal access token under Claude Security settings. The token acts as you, so it can see and change only what you can. Claude Security, Anthropic's vulnerability scanning capability built into Claude, is in beta on Enterprise plans.